A platform engineer who owns the monitoring and paging accounts is asked to approve connections for an on-call setup. His question is simple: can anything bound here change his systems, or does it only read?

In anthropics/oncall-kit, the fictional run1-webshop `STACK.md`, a map from on-call capabilities to connections, ends with a section titled "Access posture". It states that bindings are read-only and lists any exceptions. In that made-up web shop example the whole section is one line:

```markdown
## Access posture

All bindings are read-only except: none.
```

The words after "except:" are where exceptions appear, and the example lists none. When he reviews a file laid out like this example, he scrolls past the table and the Gaps section and reads what follows "except:".